A price-comparison service wants Claude to move around retailers' sites and read product pages, but it has no need for the agent to fill in form fields. The developer, used to entries like `{ "type": "bash_20250124", "name": "bash" }`, is unsure what name to give the new tool and how to trim its abilities.

The browser use toolset in the Claude API, through which Claude works in a browser that the application controls, is declared by type alone:

```json
{
  "tools": [{ "type": "browser_toolset_20260801" }]
}
```

Like the computer use toolset, the `browser_toolset_20260801` entry takes no `name`. Its member tools, the individual operations inside the toolset, include `read_page`, `find`, `form_input` and `get_page_text`. The developer turns individual member tools off through the entry's `configs` field, which is where this service would switch off `form_input`.